At the end of a trial, Bjorn deletes the device management settings that he had pushed to a dozen Macs at his game studio. He reports to his manager that the security agent is now gone from Claude Cowork, and then wonders whether that is accurate.

It isn't. For the endpoint detection and response (EDR) sensor integration in Claude Cowork, in beta for Team and Enterprise plans on Claude Desktop, removing the MDM (mobile device management) settings doesn't remove a sensor that's already installed in the local Cowork virtual machine (VM).

What changes is the startup behavior. While the settings are present, Claude Desktop copies and verifies the vendor's package at each VM start and runs its install script. With the settings removed, Claude stops running the package at later VM starts. Bjorn should correct his report to say that the already installed sensor was not removed by this step.